Opening the generated page in a text editor and typing over the ugly parts is how one developer has been tidying the test report for a knitting-pattern assistant. She has replaced dashes with scores and renamed an obscure metric by hand.

The `report.html` that the claude-api skill builds for an eval is derived from the files in the flow directory, so render problems are repaired where they originate. That means `_state.json` or the runner's `grade` output. Dashes in the full viewer's metric columns, for example, show that `grade` isn't in the `{metric_id: number}` dict form, and a cryptic metric id needs a `label`. After the correction, the builder is run again:

```bash
R="<base directory>/shared/evals/report"
B="$R/build-report.mjs"; [ -f "$B" ] || B="$R/build-report-lite.mjs"
node "$B" .claude/hillclimb/<flow>/
```

`<base directory>` is the skill's base directory, shown when the skill loads.